**Artifact templates in a Claude organization**

Artifact templates in Claude are under the control of an organization's admins, who choose which templates their organization uses. Anthropic announced this control in the changelog entry that marked Claude Docs, Claude Slides, and Claude Design as out of beta. It appeared alongside support for customer-managed encryption keys on artifacts and sharing outside the organization when an admin allows it.